Adam Ward's digest, built with Claude Code, is run by Anthropic field marketing for all of sales, according to his August 24, 2026 article. Every Monday morning, account executives across several sales segments get a Slack direct message listing three priority actions for the week, field events for their accounts, contacts already registered for upcoming webinars, relevant marketing content to share, and other follow-up suggestions. Each message is composed from the recipient's own account list.